Automation needs its own plan in a Claude Code migration from Claude Console to Claude Enterprise, because scripts and CI pipelines never go through the `/login` command that developers use. Don't delete their existing credentials before a path is set up. The first path leaves automation on a retained Console org with its API keys while just the interactive developer seats migrate. The second switches CI to an Enterprise credential: set the environment variable `CLAUDE_CODE_OAUTH_TOKEN` in CI to the token printed when someone signed in to the Enterprise organization runs `claude setup-token`.